The single most common way a proposal loses points, according to a drafting reference from Anthropic, is through good writing aimed at the wrong target: a polished section responds to a neighboring question instead of the one the solicitation posed. The fix is to return to the requirement once the draft exists and test the text against its literal wording. This guidance belongs to the grant-rfp-writer skill in Anthropic's Small Business plugin.